Connectors, the services a user connects to Claude, each take up space in a conversation. With only a small number of them, the cost is rarely noticeable. As the connector library grows, the combined overhead can limit how much room remains for the actual work: documents, code, and conversation history. Claude, Cowork, Claude Desktop, and Claude Mobile address this for all users with three tool access modes that control when and how connectors load.